**The runbook says to click a button that isn't there**

A contractor scaling up a comic shop's recommendation engine follows notes from another client's project: open the Claude Console's **Rate limits** page and ask for more capacity. Here, the page shows **Contact sales** instead.

On Claude Models on Google Cloud (Anthropic managed), the Anthropic-run Claude API reached through a Google Cloud project, the **Request higher limits** form isn't usable by an organization with any of these:

* HIPAA readiness enabled
* A zero data retention (ZDR) arrangement
* Customer-managed encryption keys (CMEK) turned on

Such an organization either sees **Contact sales** on the page or gets an error when sending the request. It has to ask its Anthropic account representative or contact sales at https://claude.com/contact-sales.

The contractor can add that route to the notes for every client, since any other organization can also contact its account representative or sales.